**I'm an admin for our Claude organization and assumed I could make the key for the Claude Tag API myself. Who does it, and what permissions should it get?**

Being an admin isn't enough. Only your organization's primary owner can create the key for the Claude Tag API, which is in beta for Claude Enterprise organizations. The primary owner creates it in **Organization settings > API** at claude.ai/admin-settings/api-access. For managing bundles, the key should have two scopes: `read:claude_tag` and `write:claude_tag`.

Treat the write scope carefully. A key with `write:claude_tag` isn't confined to things it created, because it can change credentials and network access that people added in claude.ai. Limit who holds such a key.